**Q: Tool entry types in `anthropic_beta_agents`?**

There are three. In the Anthropic Terraform provider (`anthropics/anthropic`, public beta), the `anthropic_beta_agents` data source exposes each agent's tools as `items.tools`, an Attributes List. Each entry of that list has three read-only nested attributes: `agent_toolset_20260401`, `custom` and `mcp_toolset`, all of type Attributes. Individual tool names such as `bash` or `grep` are not listed at this level. They appear further down, under `items.tools.agent_toolset_20260401.configs`. The name `custom` also occurs under `items.skills`, where it is a separate attribute with its own schema, so the full path matters when reading it.